While setting up a bookkeeping assistant for small shops, a developer reaches the permissions for his server's identity. The server will register customers and disconnect them, which sounds administrative, so he is tempted to grant the broadest access available.

For Linked billing (beta), where customers pay for Claude usage through their own Claude organization, the default is already enough. His back end calls the Claude API as the operator service account, a non-human account, through a federation rule. That rule should keep its default scope, `workspace:developer`.

This scope is what the back end needs for three jobs: creating user profiles, checking whether a shop is linked, and unlinking one. He should not add `org:admin`. That scope covers the whole Admin API, and the three jobs are already handled by `workspace:developer`.